Amara, an analyst at a retail chain, keeps a spreadsheet of organization settings that she retypes every month, and she wants a script to fill it in. The Get effective organization settings endpoint of Anthropic's Compliance API, `GET /v1/compliance/organizations/{organization_id}/settings`, suits this because its `settings` field is an array of objects, each carrying a `name`, a `value` and a `type`:

```json
{
  "name": "access_transparency_enabled",
  "value": true,
  "type": "boolean"
}
```

Her script can loop over the array and write one row per object. It should read `type` before handling `value`, since some settings hold an object or an array instead of a boolean. It should also allow for missing names: settings that an organization's administrators cannot change are omitted, apart from those that report a compliance arrangement with Anthropic.